"Update our labour rate" is the phrase that makes the Claude for Manufacturing plugin re-run `onboarding` step 10 for that one rate. The skill sets the rate's current state beside the proposed value, waits for a yes, rewrites only that line of the plant's rates file, and saves the rates page again. A second phrase, "clear our rates", sets the named rates back to "not set", and it needs the same yes before anything changes.